**Q: Our Claude Code self-hosted Agent Proxy key leaked. I revoked it, put a new one in, and the health checks pass. That closes the incident, doesn't it?**

One step remains: rotating the saved credentials that apply to sessions in the leaked key's environment.

Look in two places. Find each Claude Tag bundle that applies to sessions in that environment, and find each connector added without a bundle that reaches those sessions. For every secret and OAuth sign-in saved there, rotate it at the service that issued it. Then save the new value, or sign in again.

If more than the key may be exposed, such as the proxy's other files, its Kubernetes Secrets, or its cloud identity, follow the exposed-machine response instead.